"Tests timing out" is one of the troubleshooting entries in the e2e-tests README of the Claude Agent SDK for Python, which covers the end-to-end tests that run against the actual Claude API. It gives two pieces of advice. The first is to check that the API key is valid and has quota available. The second is to ensure network connectivity to api.anthropic.com.